A `file` block in the `anthropic_skill` resource of the Anthropic Terraform provider has one required argument, `path`, which is the file's path in the Claude skill, such as `"my-skill/SKILL.md"`. It also takes exactly one of two optional arguments: `content`, the file's content as UTF-8 text, or `source`, the path of a file on disk to upload.

```terraform
file {
  path    = "sql-style/conventions.md"
  content = "- lowercase keywords\n- one clause per line\n- prefer CTEs\n"
}
```